# Worked example: following a labeled file through the Compliance API

This example traces two uploads in an eligible Claude Enterprise organization, using the Compliance API's beta support for Microsoft Purview sensitivity labels. A sensitivity label is a marking on a file, such as Confidential.

**Upload 1: a spreadsheet added to a project**

1. A member adds an Excel spreadsheet labeled Confidential to a project. This mirrors the case that Anthropic uses to explain the beta.
2. The file type qualifies. The Compliance API shows labels for Word, Excel, PowerPoint, and PDF files, whether a member uploads them to a chat or to a project.
3. The Activity Feed has an upload event for the spreadsheet, and that event can include the ID of the Confidential label.
4. In Compliance API JSON, the field that holds a label ID is named:

```
purview_sensitivity_labels
```

**Upload 2: a PDF shared in a chat**

1. Another member uploads a labeled PDF to a chat. PDF is one of the four covered types, and chats are covered along with projects.
2. As with the spreadsheet, the upload event in the Activity Feed can carry the label's ID.
3. Because this file is in a chat, two more routes apply. The file metadata endpoint and the chat messages endpoint can also return labels for files in chats.

**How the two cases differ**

Anthropic describes the file metadata and chat messages endpoints as returning labels for files in chats, which matches the PDF. For the spreadsheet in the project, the route that Anthropic names is the Activity Feed upload event.